**Q: I figured `prewarm()` takes the same options as everything else, so I asked it to resume an earlier conversation. The promise rejected. Bug?**

That rejection is intended. In the TypeScript Agent SDK, the alpha `prewarm()` function (v0.3.282 or later) does accept an `Options` object, the same type that `startup()` takes, but three of those options are refused: `resume`, `continue`, and `forkSession`. If `options` asks for any of them, the promise rejects. The reason is that `prewarm()` starts a spare Claude Code process, and a spare has no session yet. It gets one only when you call `claim()`. Leave those three options out of the `prewarm()` call:

```typescript
import { prewarm } from "@anthropic-ai/claude-agent-sdk";

const spare = await prewarm({ options: { maxTurns: 3 } });
```